**Fetching a resource by URI in Python**

Given a URI such as `docs://documents/report.pdf`, a Python application needs some way to retrieve the matching data from a Model Context Protocol (MCP) server. The MCP client does this by passing the URI, converted with `AnyUrl`, to its session and picking out the first item in the response's `contents`. That logic lives in an async method on the client named `read_resource`:

```python
async def read_resource(self, uri: str) -> Any:
    result = await self.session().read_resource(AnyUrl(uri))
    resource = result.contents[0]
```